The automated security review features of Claude Code, meaning the `/security-review` command and the GitHub action that reviews pull requests, are available to all Claude Code users. That includes people on an individual paid plan, which can be Pro, Max, or Ultra. It also includes individual users and enterprises that have pay-as-you-go API Console accounts.